# Code review: editing name and metadata on a Claude API user profile

**Context.** A user profile is the Claude API's record of an entity that a platform serves. This change renames a customer and tries to drop the `trial` tag from the profile's metadata through the beta Update User Profile endpoint, `POST /v1/user_profiles/{user_profile_id}`. The stored metadata is currently `{"plan": "basic", "region": "east", "trial": "yes"}`. The submitted body is:

```json
{
  "name": "Example Corp",
  "metadata": {"plan": "pro", "region": "east"}
}
```

**Comment 1: `trial` survives this request.** The author assumed that `metadata` replaces the stored map. It is merged instead. `plan` is overwritten with `"pro"`, but `trial` was not provided, so it stays as it is. Removing a key requires sending it with an empty string as its value.

**Comment 2: `region` is unnecessary.** Keys that are not sent are left unchanged, so repeating an unchanged value adds nothing. The endpoint as a whole follows the same rule: any field omitted from the body keeps its stored value.

**Comment 3: `name` is fine.** When present, it replaces the stored name, and when omitted, the name stays. The parameter accepts a string or null, and a string must be 1 to 255 characters long. Please stop the form from submitting an empty name, since it falls below the minimum length.

**Comment 4: validate metadata sizes.** The parameter is a map of strings with at most 16 keys. A key can be up to 64 characters and a value up to 512.

**Suggested body:**

```json
{
  "name": "Example Corp",
  "metadata": {"plan": "pro", "trial": ""}
}
```